After a Zoom network test finishes, a support analyst wants more than the final result. She would like every interim reading too, so that she can look back over what happened during the run. She asks her developer how to keep them.

The Comprehensive Network Diagnostic Pattern, an example in the Zoom plugin in Anthropic's knowledge-work-plugins repository, does this with the Zoom Probe SDK (`@zoom/probesdk`). Its function `runComprehensiveDiagnostic()` creates an empty array called `statsHistory`. The callback given to `startToDiagnose` pushes each `stats` object into that array, and the function returns the array alongside the final report:

```javascript
const statsHistory = [];

const report = await prober.startToDiagnose(jsUrl, wasmUrl, config, (stats) => {
  statsHistory.push(stats);
});

return {
  report,
  statsHistory,
};
```

Because the readings are saved as they arrive, the caller receives `{ report, statsHistory }` and the analyst has both the outcome and the history.